# Before you commit to self-hosting: three planning questions

A self-hosted environment in Claude Managed Agents (beta) is a work queue served by a worker that you operate. Answer these questions before building one.

## What are you trying to control?

If the goal concerns where the agent's code executes, self-hosted sandboxes are the relevant feature. If it concerns how Anthropic connects to MCP servers in your network, look at MCP tunnels. The two decisions are independent, and either feature works without the other.

## What do your sessions attach?

List the resource types in use. Only `memory_store` carries over to a self-hosted environment. A `file` or `github_repository` resource gets a 400 error, and scheduled deployments that target the environment are held to the same limit. Plan to stage files for each session that needs its own inputs.

## Are you going through a cloud platform?

The answer sets how much you build and how the worker signs in.

- **Claude Platform on AWS:** pick between AWS IAM (SigV4) and an API key generated in the AWS Console. The IAM principal behind the worker receives the `AnthropicSelfHostedEnvironmentAccess` managed policy, along with `sts:GetWebIdentityToken` and `sts:TagGetWebIdentityToken` in a policy of your own.
- **Claude Models on Google Cloud (Anthropic managed):** allow time to write the worker, because you don't run a prebuilt one. Your code talks to the Environments Work endpoints directly using Google Cloud credentials. One role, `roles/claude.user` on the project, covers all the permissions that the worker needs. Design the host so that tool calls can't reach those credentials.